**Briefing: the Finaloop plugin in the Claude marketplace**

Finaloop is a plugin listed in the Claude marketplace on claude.com, at the address `https://claude.com/marketplace/plugins/finaloop`. The listing states its purpose in a single sentence: "Work with your Finaloop books and business data from your AI assistant."

That sentence names two kinds of material, a user's Finaloop books and the user's business data, and one place where the work happens, the user's AI assistant. The word "your" addresses people who already have books and data in Finaloop and want to work with them from an assistant.

Two organizations appear on the listing, each in a different role. Finaloop is the maker: the "Made by" field gives its name, so the plugin and its developer share the same name. Anthropic appears in a label, "Anthropic verified", shown beside the plugin's description. The plugin is therefore a Finaloop product that carries Anthropic's verified mark, and Anthropic is not credited as its author.

The listing also has a "Plugin source" field, whose entry reads "View source".